Consider two projects that use the Model Context Protocol (MCP). The first runs its MCP server locally and wants that server's prompts and resources. Any one of those needs, or a wish for more control over the connection, points to the beta MCP helpers in the Anthropic TypeScript SDK (`@anthropic-ai/sdk/helpers/beta/mcp`). The second project has a remote server reachable at a URL and cares only about its tools. For that case the Claude API lets Claude connect to the server directly through the `mcp_servers` parameter.